**`client.beta.organization.analytics` in the Anthropic TypeScript SDK**

`client.beta.organization.analytics` is the beta resource that groups organization analytics in the Anthropic TypeScript SDK. Its sub-resources, such as `summaries`, `users`, `connectors`, `usage` and `costReport`, each expose one method, `list({ ...params })`. That method issues a GET request to a path beginning with `/v1/organizations/analytics/` and returns a page-cursor type, meaning a type whose name ends in `PageCursor`. Here `client` is the SDK client and `params` holds the request parameters.

```ts
client.beta.organization.analytics.summaries.list({ ...params })
// GET /v1/organizations/analytics/summaries
client.beta.organization.analytics.costReport.list({ ...params })
// GET /v1/organizations/analytics/cost_report
```